**Which registry hosts the Helm chart for the Claude Enterprise MCP tunnel, and how should my commands refer to it?**

The chart is an OCI artifact at `oci://us-docker.pkg.dev/anthropic-public-registry/charts/tunnel`. Commands refer to it pinned by both version and digest, in this form:

```text
oci://us-docker.pkg.dev/anthropic-public-registry/charts/tunnel:<chart-version>@<chart-digest>
```

That same reference appears in `helm upgrade`, which deploys a change to a Helm install, and in `helm template`, which renders manifests for `kubectl apply` or Kustomize. Fill the placeholders with the chart version and digest that you recorded (for `helm upgrade`) or verified (for `helm template`). If you no longer have the digest, the Helm upgrade options cover that case. For a new release, begin with the upgrade procedure, which verifies and prepares the release first.